Raw user conversations and customer-specific data are not made available to Anthropic employees by the system that Anthropic runs for research and for aggregate product-usage analysis. That system is Clio, and the restriction holds when Clio is used for those purposes. Safety-focused Clio runs follow another arrangement: their results can be linked back to individual accounts, and strict access controls limit viewing to a small number of authorized staff.